**Timeline: one Windows machine across an Anthropic Sandbox Runtime upgrade and rollback**

The Windows install of Anthropic Sandbox Runtime (srt), which is alpha, records a setup version. This sequence follows a machine through the release that raised it from 2 to 3.

**First install.** Setup runs once per machine, self-elevating with one UAC prompt:

```powershell
npx @anthropic-ai/sandbox-runtime windows-install
```

**The newer release arrives.** It raises the setup version to 3 because it keeps write grants on project directories between sessions. Until the install is repeated, `initialize()` and `checkDependencies()` report that a different release set up the sandbox and say to re-run the install. Nothing is granted or run in this state.

**The install is re-run.** The same command, with one more UAC prompt, upgrades the existing install in place, and nothing has to be uninstalled first. The command is idempotent: each re-run rotates the password of the `srt-sandbox` account and reconciles the Windows Filtering Platform filter set.

**An older release is started on the same machine.** It now refuses to start its sandbox, which keeps it from running commands under a token that the kept grants were not made for. Its message also says to re-run the install, but doing that with the older release is a downgrade.

**A deliberate rollback.** Order matters here. First `windows-uninstall` is run with the newer release, or each user who ran sandboxed sessions runs `srt-win acl forget --all`. The older release is installed only afterwards. Its installer does not know about the kept grants and leaves them in place, and under its token those grants would let any sandboxed command write to those directories. The directories that still carry a grant are listed by `srt-win user status`, under `persistent_grants.roots`.